**Questions and answers: the Bain & Company and Anthropic partnership, from a client's side**

*What problem is the partnership meant to address?*
Bain & Company and Anthropic announced it on August 25, 2026, as a global partnership to help enterprises get past AI experiments and into deployments whose business results can be measured.

*What kinds of engagement does it cover?*
The firms said their joint client work would span AI strategy, technology modernization, and AI-enabled operations.

*Is there any reported result?*
According to the announcement, Bain has helped clients reach productivity gains of 30% to 50%. Those gains came across multiple engagements with complex legacy codebases where no architectural context already existed.

*How does Bain describe the value?*
Philippe d'Arabian, Bain's Executive Vice President and Global Head of Partnerships, said the partnership brings Anthropic's frontier AI technology together with Bain's deep strategic and industry expertise "to help clients turn the potential of AI into meaningful business results."

*Had joint work started when the partnership was announced?*
Yes. At that time Bain and Anthropic were already engaged together with clients in multiple industries.

*What did the firms expect next?*
They expected that, as the partnership developed, they would widen their collaboration wherever the highest-value opportunities exist.